A technical lead, Marcus, is onboarding two contractors to a project that runs inside Zoom. One wants working code for breakout rooms, the other needs a list of events, and Marcus wants to tell them where to look.

The zoom-apps-sdk skill in the partner-built Zoom plugin (anthropics/knowledge-work-plugins) sorts its Zoom Apps SDK documentation into four folders:

- `concepts/` covers architecture, running contexts (where an app runs) and security.
- `examples/` holds complete working code: quick start, In-Client OAuth, Layers immersive and camera modes, collaborate mode, guest mode, breakout rooms and app communication.
- `troubleshooting/` covers common issues, debugging and migration.
- `references/` documents APIs, events, the Layers API, OAuth and Zoom Mail.

Marcus points the first contractor to `examples/breakout-rooms.md` and the second to `references/events.md`.